Adaptive thinking needs no configuration on Claude Opus 5+ and Claude Sonnet 5+. A Claude API request to one of these models gets it by default, so a TypeScript SDK call that sends just `model`, `max_tokens` and `messages` still uses the adaptive mode. The parameter being omitted is `thinking`, whose explicit form would be:

```typescript
thinking: { type: "adaptive" }
```